The identity server behind a community-radio scheduling tool is public, but it listens on port 8443. Its developer wants Anthropic to download the signing keys from it so that the tool can call the Claude API without a stored key.

In Workload Identity Federation, the federation issuer (the registered identity provider) has a JWKS source, which controls how Anthropic gets the public keys for verifying JWT signatures. The default, `discovery`, suits any provider that serves `/.well-known/openid-configuration` at its issuer URL. With `explicit_url`, the issuer points directly at a JWKS endpoint.

Any issuer or JWKS URL that Anthropic fetches must use `https`, port 443, and a public DNS hostname resolving to public IP addresses. IP literals are not accepted. Port 8443 fails that test, so the developer serves the keys on port 443 under a public hostname and selects `explicit_url`.